Six months of on-call rotations at a parking-garage software firm never mentioned the link that lets Claude query gate sensors on the internal network. The team lead assumed Anthropic looked after all of it and now wants a runbook.

The link is an MCP tunnel on Claude Platform (research preview), which joins a workspace to private Model Context Protocol (MCP) servers. Several of its operational security tasks belong to the organization and should go in the runbook:

1. Manage the server certificate and renew it before it expires.
2. Configure OAuth on each MCP server behind the tunnel.
3. Restrict network access for both the proxy (Anthropic's routing component, which runs in the firm's network) and the MCP servers.
4. Notify Anthropic if a breach is suspected.

Anthropic validates the firm's CA certificate before connecting to the proxy, but managing the server certificate stays with the firm.